Dremio's Model Context Protocol (MCP) server is the component behind the Dremio Cloud listing in the Claude marketplace. According to that listing, the server allows AI agents to do three things securely with enterprise lakehouse data: access it, query it and reason over it. Dremio says agents do this work through the company's unified semantic layer.